A poor technique-application match can arise when a proposal locks in both its problem and its solution. Engineering a T cell to supply glucagon-like peptide-1 (GLP-1) continuously is one illustration: better delivery of a GLP-1 receptor agonist is the fixed problem, and the engineered T cell is the fixed solution. This proposed project is the case study used in Phase 2 of the Parameter Fixation Strategy, part of the scientific-problem-selection skill in Anthropic's Bio-Research plugin.